"What did it look like before?" asks the support manager at a ticket-resale platform, looking at a log record that shows only the new list of websites for Claude in Slack. The developer searches the record for old values and finds none.

The record is a `ccr_agent_proxy_rule_updated` event from the Activity Feed, and it describes a Claude Tag domain entry as it is after the change. The earlier state is in the previous event that has the same `rule_id`. Comparing the two events shows differences in fields such as `hosts`, `ports`, `methods` and `action`.

The comparison doesn't show an edit to the text of a path pattern or path prefix. The feed also records nothing for changes made while the Compliance API is off, and `hosts` and `methods` are empty for organizations with a customer-managed encryption key. The Claude Tag API is in beta for Claude Enterprise organizations only.